**Side-by-side comparison: the three document formats for Claude citations**

The citations feature of the Claude API accepts PDFs, plain text and custom content, where custom content means a list of content blocks that you prepare yourself. The format determines how the material is split into chunks (the smallest citable pieces) and how a citation reports its location.

| | PDF | Plain text | Custom content |
|---|---|---|---|
| Chunking | Text is extracted, then split into sentences | Split into sentences | None added; blocks are used as supplied |
| Location reported | Page number range | Character index range | Content block index range |
| Counting starts at | 1 | 0 | 0 |

Three observations follow from the table.

First, pages are the odd one out. Characters and blocks count from 0, and so does the document index that says which document was cited, but the opening page of a PDF is page 1. End values are exclusive in all three range types.

Second, sentence splitting is the automatic default for two of the three formats. Material such as bullet points or a transcript may call for more control over citation granularity. In that case, send a custom content document and choose the boundaries yourself, for example one block per bullet.

Third, no column offers image citation. Claude cites text only. A photograph or chart inside a PDF can't be cited, even though the text extracted from that same PDF can.